**Pulling spend for one cost code**

Spend for claude.ai Projects tagged with cost code CC4410 is selected on `GET /v1/organizations/analytics/cost` with `tags[claude_project][cost_code][]=CC4410`. Writing `claude_apps` in place of `claude_project` matches what the `tags.claude_apps[cost_code]` grouping displays: the chat or session's value for usage outside a Project, otherwise the Project's value. Request logs may capture these keys and values, since they are part of the URL. Parent organization API keys, and organizations that can't use these tags, receive a 400 for the `tags` filter. This Claude API endpoint is in beta and excludes organizations with HIPAA readiness enabled.

```http
GET /v1/organizations/analytics/cost?starting_at=2026-09-01T00:00:00Z&tags[claude_apps][cost_code][]=CC4410
anthropic-beta: analytics-usage-cost-2026-08-24
```